**Replacing a PHP `foreach` over the runner with one call**

A PHP job that loops over every Claude message but outputs only the last one can drop that loop. A single call returns the closing message, and the remaining work is to echo its text blocks. That call is `runUntilDone()`, available on the beta tool runner that `$client->beta->messages->toolRunner(...)` creates, stored here as `$runner`.

```php
$finalMessage = $runner->runUntilDone();

foreach ($finalMessage->content as $block) {
    if ($block->type === 'text') {
        echo $block->text, "\n";
    }
}
```